**Questions and answers about Clawifi in the Claude marketplace**

*What does Clawifi do?*
According to its marketplace listing, Clawifi works with web content in six ways. It can search, fetch, scrape, crawl, map and extract that content.

*How are those operations carried out?*
The listing says that they go through the hosted Clawifi API, an application programming interface that shares its name with the plugin.

*What kind of tool does the listing say it is?*
The phrase used there is "Agent-native internet gateway". Those words open the description, and the six web operations follow them.

*Did Anthropic make Clawifi?*
The maker credited for Clawifi is a different company. The entry reads "Made by ReARC Labs Inc."

*Where does Anthropic's name appear, then?*
It appears in a label on the entry, which marks the Clawifi plugin as "Anthropic verified".

*Where is Clawifi listed?*
Clawifi has a page among the plugins in the Claude marketplace on claude.com, at https://claude.com/marketplace/plugins/clawifi. That page shows the plugin's name, the verification label, the one-sentence description and the credit to ReARC Labs Inc.